**Collecting only the final answer from a response that includes thinking**

Once thinking is enabled, not every entry in a Claude API response is answer text: reasoning arrives in its own blocks inside the same `response.content` array. TypeScript code that wants the two parts in separate variables has to check each entry's kind. Blocks of type `text` expose `block.text`, blocks of type `thinking` expose `block.thinking`, and the property that tells them apart is `block.type`. In this example, `response` comes from `client.messages.create` in the TypeScript SDK:

```typescript
let reasoning = "";
let answer = "";
for (const block of response.content) {
  if (block.type === "text") {
    answer += block.text;
  } else if (block.type === "thinking") {
    reasoning += block.thinking;
  }
}
```